**The two product roles in MCP Enterprise-Managed Authorization**

Enterprise-Managed Authorization for the Model Context Protocol (MCP) involves two products besides the MCP client. One is the enterprise identity provider (IdP), which issues the ID-JAG (Identity Assertion JWT Authorization Grant). The other is the MCP server's authorization server, which accepts the ID-JAG and returns an access token. The two roles do not require separate products, since one product can fill both.